Conversion tracking analytics on anthropic.com and claude.ai is handled by two LinkedIn cookies: a 7-day cookie, `li_giant`, and a session cookie, `oribi_cookie_test`. LinkedIn's other two analytics cookies there are the 1-day `ln_or` and the 1-year `oribili_user_guid`. For performance and analytics, Anthropic uses various Google Analytics cookies plus two first-party cookies on the same two domains with a 1-year lifespan, `ajs_anonymous_id` and `ajs_user_id`. None of these is required to deliver Anthropic's Services.